**`skills.data`, `id` and `display_name` (Python SDK)**

`.data` is the attribute that holds the Agent Skills returned when the Python SDK lists them through the Claude API's Skills API. Every item inside it exposes an `id` and a `display_name`. Assuming that imports and `client` setup come earlier in the script, the attributes are read like this:

```python
skills = client.skills.list(source="anthropic")

for skill in skills.data:
    print(f"{skill.id}: {skill.display_name}")
```

Here the IDs printed are those of Anthropic's managed Skills: `pptx`, `xlsx`, `docx` and `pdf`.